**A tool that ran twice, or never ran**

Two bugs can follow from driving tool execution off idle events in Claude Managed Agents (beta). A tool may run repeatedly, because several `session.status_idle` events can name the same call. A call may also sit unanswered, because the agent kept working and the `requires_action` idle event came far later or never. Handling every call as its event arrives, and running it a single time, avoids both. This timing applies to sessions that use async tools, where the agent continues while a call waits for you.